**Error codes of the Delete File endpoint (Claude API)**

Delete File (`DELETE /v1/files/{file_id}`) in the Claude API has four specific error codes, and every one of them comes with HTTP status 400:

- `claude_code_key_creator_not_member`
- `cmek_key_disabled`
- `cmek_key_network_blocked`
- `organization_on_hold`

This list is not the complete set of possible failures. Any Claude API method can also return the general HTTP errors, and Delete File is no exception.